# Questions and answers: keeping up with change in Claude for Legal

These answers concern named agents in Anthropic's Claude for Legal repository, whose outputs are drafts for attorney review.

**Which agents notice when practice drifts from written standards?**
In the `commercial-legal` plugin, Playbook Monitor watches the deviation log and, when a clause has drifted, proposes playbook updates. In `privacy-legal`, Privacy Policy Monitor checks for policy drift by sweeping saved Privacy Impact Assessments (PIAs), data processing agreement (DPA) reviews and triage results.

**Are both of them scheduled?**
Playbook Monitor is a scheduled agent with no slash command. Privacy Policy Monitor is run with `/privacy-legal:policy-monitor`.

**What else runs on a schedule in `commercial-legal`?**
Deal Debrief makes a weekly pass over signed agreements that contain playbook deviations and prompts the attorney to log context while memory is fresh. Renewal Watcher scans the contract register for renewal and cancel-by deadlines.

**What if a regulation affecting privacy is new or has changed?**
Privacy Reg Gap Checker, at `/privacy-legal:reg-gap-analysis`, diffs that regulation against the current privacy policy and practice.

**What if the change is a move into a new country?**
The `employment-legal` plugin's International Expansion Planner, at `/employment-legal:expansion-kickoff`, kicks off EOR-vs-entity planning, where EOR means employer of record, and the briefing of outside counsel.

**Where do short employment questions go?**
Wage & Hour Q&A, at `/employment-legal:wage-hour-qa`, provides jurisdiction-aware employment Q&A for the "quick question" channel.